**My export from another assistant included my hobbies and my dog's name, but Claude only seems to know about my projects. I thought an import copied everything?**

A memory import into Claude isn't guaranteed to be a full copy. Claude's memory is designed to focus on work-related topics, because its purpose is to make Claude a more effective collaborator. As a result, imported personal details that have nothing to do with work may not be retained, which fits what you're seeing. If a particular detail matters, add it yourself by opening Claude's memory from Settings > Your Claude. On the legacy memory experience you add it as an edit, and on the new experience you use the "Tell Claude what to change" box or ask Claude in chat.